On a Team plan, the `availableModels` list in Claude Code server-managed settings affects Cowork, the agentic-work tab in the Claude Desktop app, at two levels. Cowork's model picker normally hides or greys out models outside the list, wherever the session runs. For remote Cowork sessions, the server also checks the model a user picks and rejects one that isn't listed. For Cowork sessions on the user's machine, the list isn't enforced beyond the picker.